Open beta is the release stage given for Greenhouse MCP (Model Context Protocol) in the Claude marketplace. The statement closes the description of the Greenhouse plugin, which brings recruiter workflows like debriefs, interview calendars and draft scorecards to Claude using Greenhouse data. The exact wording on the listing is "Greenhouse MCP is in open beta."